A wedding-catering marketplace creates its menu-research agents from two places: an old job that posts hand-built JSON, and a newer service that uses a typed SDK. The team hears that tool settings for Claude Managed Agents changed and wonders which of the two needs attention.

The change came on August 19, 2026, and concerned the `configs` array of `agent_toolset_20260401`, the array that holds an entry for each tool. An entry was identified by its `name`, and the `type` field was optional. Requests passing only `name`, `enabled`, and `permission_policy` therefore continued to work, so the old job's JSON can stay as it is if those are the only fields it sends.

The newer service is the one to review. In the typed SDKs, `configs` entries became per-tool types, so the code that constructs an entry for `web_search` or `web_fetch` should be checked against the type for that tool.